From a terminal, three things are enough to read one Claude model's metadata: an API key, the exact model ID and the version value `2026-10-21`. The key goes in the `x-api-key` header and the version value in the `anthropic-version` header. The ID is appended to the Claude Models API path `/v1/models/` on `api.anthropic.com`, and the response comes back as JSON.

```bash
MODEL_ID="claude-opus-4-8"
curl "https://api.anthropic.com/v1/models/$MODEL_ID" \
  -H "anthropic-version: 2026-10-21" \
  -H "x-api-key: $ANTHROPIC_API_KEY"
```